**Q: Our backend is in Go. After a compaction we keep a few recent turns. Is there a server-side switch so that leftover thinking blocks don't break the request?**

There is. After threshold compaction (beta) replaces history with a summary, kept thinking blocks fail the prefix check on models with preserved thinking. To have the Claude API drop them, set `PrefixMismatchBehavior` to `"drop_block"` in your thinking block binding settings, and send the `thinking-binding-controls-2026-08-01` beta header. C# uses the same spelling as Go. Java and PHP call it `prefixMismatchBehavior`, and the base name is `prefix_mismatch_behavior`.

Check your model first. On Claude Sonnet 5.5 and Claude Haiku 5.5, the setting takes effect only with `thinking: {"type": "adaptive"}`. Under any other thinking setting on those two models, your code must remove the blocks.